`anthropic.NewUserMessage` builds a user turn for the Claude API in the Anthropic Go SDK. Its arguments are content blocks. Text is first wrapped with `anthropic.NewTextBlock`, and a slice of tool results of type `[]anthropic.ContentBlockParamUnion` is expanded into the call with `...`. The resulting value goes into a `[]anthropic.MessageParam`, the type of a request's `Messages` field.

```go
messages := []anthropic.MessageParam{
	anthropic.NewUserMessage(anthropic.NewTextBlock("What is a quaternion?")),
}

// later, once toolResults has been filled
messages = append(messages, anthropic.NewUserMessage(toolResults...))
```